**`print()` in `bedrock_entrypoint.py`**

In `bedrock_entrypoint.py`, part of Anthropic's archived Long-Horizon Coding Agent Demo, `print()` statements write to stdout but never show up in CloudWatch. Only Python's `logging` module is hooked by OTEL (OpenTelemetry) auto-instrumentation. The onboarding guide says to use `logger.info()` instead, with the logger set up like this:

```python
logging.basicConfig(level=logging.INFO, format='%(asctime)s [%(name)s] %(levelname)s %(message)s')
logger = logging.getLogger("agent.entrypoint")
# Use: logger.info("...") NOT print("...")
```